A revenue operations director reads Anthropic's January 26, 2026 announcement of interactive connectors in Claude, tools that open inside the conversation through MCP Apps. Her company runs on Salesforce, and she wants to know whether her team could use it there on day one.

At the time of the announcement, it was not yet available. Anthropic listed Salesforce as coming soon, separate from the nine tools usable directly in Claude. The planned connector was described as bringing enterprise context to Claude with Agentforce 360, "enabling teams to reason, collaborate, and act from a single, connected interface." One related tool was already on the list of nine: Slack (from Salesforce), which lets users search and retrieve conversations, generate message drafts and review them before posting.